# Timeline: what `messages` holds as a Claude API conversation is compacted on demand

Compaction on demand is a beta feature of the Claude API in which the application asks Claude to summarize older turns, and the summary comes back as a compaction block. This timeline follows the `messages` list of one long chat about a home renovation.

**Turns 1 to 40.** The list grows normally. No compaction has occurred, because the application alone decides when it happens.

**The first summary request.** After turn 40 the application sends a request that carries the top-level `compaction` parameter and the beta header `compact-2026-09-04`. That header belongs to the on-demand kind only; compaction at a token threshold, which the API triggers itself, has a different one.

**What the summary covers.** The user pasted exact room measurements in turns 39 and 40, and Claude must see them word for word. The application therefore keeps those recent turns, and the summary covers turns 1 to 38 only.

**The swap.** The application removes turns 1 to 38 and puts the returned block at the front. `messages` now holds the block, then turn 39, then turn 40. Under threshold compaction, the same outcome would require pausing after compaction and reinserting the two turns.

**Turns 41 to 80.** New turns accumulate behind the block, and the conversation becomes long once more.

**The second summary request.** Beginning with a compaction block does not disqualify a conversation from another round, so the application compacts again and places the new block first, in place of the messages it summarizes.

One restriction applies to the whole timeline: compaction on demand cannot be used with message threads.